A portfolio analyst is puzzled: a company turns up in a lookup without trouble, yet a search for its fundraising history returns nothing at all. She suspects a data fault. The sector seed reference (`sector-seeds.md`) of the S&P Global plugin's funding-digest skill, in the anthropics/financial-services repository, describes this as expected behavior for certain companies.

Seeds are the starter companies listed for each sector. According to the reference, seeds marked as subsidiaries or as acquired will still resolve in `get_info_from_identifiers`, where their status reads "Operating Subsidiary", but they will return zero funding rounds. A successful lookup therefore doesn't show that a company has rounds to report. The skill's instruction is to skip these companies for funding queries, so the analyst should check whether the status field reads "Operating Subsidiary".